# Pull request review: "Disable zoom to shrink requests"

The change affects an agent that runs Claude Sonnet 5 on the Claude API with the computer use toolset, a single `tools` entry that supplies 17 member tools for desktop control.

Before:

```json
{ "type": "computer_toolset_20260801" }
```

After:

```json
{
  "type": "computer_toolset_20260801",
  "configs": {
    "zoom": { "enabled": false }
  }
}
```

**Comment 1: the description overstates the saving.** It says the change removes most of the tool overhead. With default members, the toolset adds about 4,590 input tokens to a request on Claude Sonnet 5, and about 4,520 on the other supported models. That amount covers the member definitions and the tool use system prompt, charged under standard tool use pricing. Turning off `zoom` takes away about 410 tokens, which is under a tenth of the total.

**Comment 2: please measure.** Run both variants through the token counting endpoint for an estimate, then compare `usage` on real responses, where the exact count appears.

**Comment 3: consider accuracy.** The agent works in a niche desktop tool with tiny buttons while a second application is open. Claude Sonnet 5 might misjudge or hallucinate the coordinates it outputs, and it might select the wrong tool or act unexpectedly. Reliability can be lower in niche applications and when several are in play. When clicks land near a small target but miss, keeping `zoom` enabled and implemented lets Claude inspect the region at full resolution.

**Comment 4: the prompt.** Whatever happens to `zoom`, this multi-application task calls for careful prompting, and the current prompt is one line.

**Verdict:** changes requested. Disabling `zoom` is appropriate if the environment doesn't implement it; this one does.